**Briefing: the MCP Connections - Automations.app plugin**

MCP Connections - Automations.app is a plugin in the Claude marketplace. Its maker is Automations.app, and it packages 12 skills for working with MCP (Model Context Protocol) connections. According to its marketplace listing, the skills span remote servers, OAuth, API keys, tool discovery, scoped agent access, safe gateway mapping, troubleshooting and revocation.

*Developer tier.* The plugin carries the Verified tier. In the Claude marketplace, that label means the plugin comes from a developer whose identity Anthropic has verified.

*Two planning skills.* Two of the 12 skills produce plans for how a connection is laid out, and they address different arrangements.

- `mcp-agent-connection-plan` prepares an MCP connection plan for an AI host. The plan relies on an authorized workspace connection and has three stated parts: the supported host configuration, the grant flow and a read-only test.
- `mcp-gateway-mapping` deals with a platform that sits in the middle. It plans how an authorized platform can take the MCP host/client role toward an external server and then present capabilities to downstream agents. Only explicitly approved capabilities are presented, and the plan avoids conflating credentials or server roles.

Authorization is a condition in both descriptions. The first skill assumes that the workspace connection is authorized, and the second assumes that the platform is authorized and that each capability it passes downstream has explicit approval.